PitchBook Premium, which brings PitchBook data into Claude for PitchBook clients, lists the following deal, investor and fund tools:

```
pitchbook_get_deal_participants
pitchbook_get_deal_cap_table
pitchbook_get_investor_funds
pitchbook_get_investor_investments
pitchbook_get_fund_lp_commitments
pitchbook_get_fund_portfolio_holdings
```

The six names divide evenly into three pairs. Two start with `pitchbook_get_deal_`, two with `pitchbook_get_investor_` and two with `pitchbook_get_fund_`.